Teams that already have summarization code, and that swap the entire history for the summary, have a reason to skip the Claude API's beta server-side compaction. Their code owns the call, the prompt and the rewrite of the history, and the summary goes out as their own message with no beta header or parameter. Background operation and verbatim recent turns are both possible. The catch concerns Claude models with preserved thinking, where any kept turn's thinking fails the prefix check. This option is running your own summarizer.